**Standard JSON parsing for tool input**

A standard JSON parser is the right way to read a tool call's `input` (C#, Go: `Input`) on Claude Opus 5.6. The model might escape Unicode characters or forward slashes differently than Claude Opus 4.5 and Claude Opus 4.1 do. Code arriving from Claude Opus 4.1 has one more item to review: string parameters retain their leading and trailing newlines on Claude Opus 5.6, so any tool that depends on exact string matches should be checked.